**Saved replies in agent view**

A saved reply is a peek panel message that Claude Code couldn't deliver to a background session but kept for later. In agent view (`claude agents`, research preview), the delivery error message says whether the reply was saved. Claude Code sends a saved reply as the session's next prompt the next time you restart the session. Replies prefixed with `!` or `/` are never saved. Any reply that wasn't saved has to be sent again.